**Q: I thought any Claude Code hook could hand environment variables to the commands Claude runs afterward. In my PreToolUse hook there's nothing to write to. Why?**

The mechanism is `CLAUDE_ENV_FILE`, an environment variable holding a file path where a hook can persist environment variables for the shell commands Claude runs later in the session. Only four hook events have access to it: `SessionStart`, `Setup`, `CwdChanged`, and `FileChanged`. Other events, `PreToolUse` included, don't get it, so move that logic into one of the four.

The shell matters too. A hook that runs in PowerShell has no access to `CLAUDE_ENV_FILE`, whether it runs there through `"shell": "powershell"` or by default on Windows without Git Bash.